While wiring a podcast transcription app on EC2 to Claude, a developer asks AWS for an identity token and the STS client answers that the operation does not exist.

The app is using the STS path of Workload Identity Federation, in which a token from AWS STS `GetWebIdentityToken` is exchanged for access to the Claude API. That operation is available only on regional STS endpoints. Two things need checking when the client says it is missing.

First, pin the STS client to a region, for example `us-east-1`. In Python with boto3:

```python
import boto3

sts = boto3.client("sts", region_name="us-east-1")
```

The AWS CLI equivalent is `--region us-east-1` on `aws sts get-web-identity-token`. Second, make sure the installed version of the AWS SDK includes the `GetWebIdentityToken` API.